**Q: I've negotiated plenty of contracts. What makes Claude Academy's vendor negotiation prompt for Claude Cowork better than "compare these and give me talking points"?**

Four choices make it work. First, it names the redline table's columns (clause, current, proposed, our position), so nothing slips through and Legal can scan the table in two minutes. Second, it requests three asks ranked by value, so you enter the call knowing what to trade and what to hold. Third, it asks for the walk-away line, because the brief isn't finished until it says when you would leave the table. Finally, the work is grounded in your own spend data, so Cowork builds the argument from your numbers and not from the vendor's slide.